After patching the charging-session logic of an EV charger network, a lead agent sends one identical message to both of its helpers. The reviewer lacks the rules that the code must uphold, and the test writer lacks a command to run.

Subagents in a Claude Managed Agents (beta) multiagent session see none of the lead's conversation, so each needs a self-contained brief fitted to its job:

- The concurrency reviewer gets the changed file paths and the invariants that must hold, such as "a connector has at most one active session."
- The test writer gets the module path, the behavior to pin down and the test command.

Each specialist's `description`, which the lead reads when choosing whom to spawn, says what to hand it. The test writer's includes: "Give it the module path, the behavior to pin down, and the test command; it adds test files, runs them, and reports results with output."